A Google identity token issued for some other consumer should not be exchangeable for a Claude API access token. In Workload Identity Federation, an Anthropic federation rule for Google Cloud turns such tokens away by pinning the value the workload asks the metadata server for, such as `https://api.anthropic.com`. The two values must be exactly the same. That pin is the `audience` field of the rule's `match` block:

```json
{
  "match": {
    "audience": "https://api.anthropic.com"
  }
}
```